# Two ways an agent loop loses its prompt cache

Prompt caching on the Claude API pays off when a request begins with content that an earlier request already cached. That content is then read from the cache instead of being written again. Anthropic's August 2026 tests of an issue-triage agent on Claude Sonnet 5, all with the 5-minute cache and costed at list prices, show one recurring loss and one occasional loss.

**The recurring loss: volatile text placed first.** On August 18, 2026, a 20-issue triage job ran three times with a 25-token status line at the front of the system prompt. Those runs cost between $4.12 and $4.47 USD, averaging $4.24 USD, and read nothing from the cache. That is more than the same job cost with caching switched off. Three other runs put the identical line at the end of the newest user turn, after the last cache breakpoint (the marker that ends a cached portion of the prompt). They cost $0.55 to $0.61 USD, averaging $0.59 USD. A later re-run with the same configuration produced $4.28 USD and $0.61 USD.

**The occasional loss: a configuration change partway through.** On August 24, 2026, a longer variant of the agent changed its top-level effort and gained one tool in the middle of a session. The effort change rewrote 39,000 cached tokens, and the new tool rewrote 60,000. Cache reads made up 85% of prompt tokens in those sessions, against 91% when nothing changed.

The two cases look different in the `usage` fields. The misplaced status line left no cache reads at all, while the mid-session edits appeared as two large rewrites and a six-point drop in the share of cache reads.